At a design agency, an operations manager named Ingrid has two different worries about the coding assistant her web developers use. One of its built-in tools she doesn't want available at all. Another is useful, but she wants a person to say yes before Claude uses it. Until now she has relied on a reminder at the weekly meeting.

The developers work in Code, the Claude Code interface embedded in Claude Desktop on third-party (3P), and each worry has its own configuration key. To take a tool out of Code sessions, an administrator uses `disabledBuiltinTools`. To keep a tool but require approval for it, the administrator uses `builtinToolPolicy`. Ingrid has the first tool removed with `disabledBuiltinTools` and the second put under `builtinToolPolicy`. Each key is set where the devices get their Claude Desktop on 3P configuration.